# Code review: a CI step that checks an MCP server

A pull request adds this step, which uses the MCP Inspector CLI to check a Model Context Protocol server defined in a config file:

```bash
mcp-inspector --cli --config ./ci-servers.json --server my-server --method tools/list
```

**Comment 1: state the authorization behavior.** The CLI's default is the loopback OAuth flow that the Inspector TUI also uses, in which a browser opens and the process waits on a localhost callback. A CI job can't complete that callback. When there is no TTY on stdin or stderr and neither `--stored-auth-only` nor `--use-stored-auth` is passed, the CLI fails fast with `auth_required` and avoids a fifteen-minute wait. Please add `--stored-auth-only` anyway, since it is the flag meant for CI. It rules out interactive OAuth, step-up and auto-opening a browser. The run uses tokens from the shared store, or fails at once with `auth_required` when none are there.

**Comment 2: assert that the tool exists.** The step lists tools but never checks for `get_weather`. This version fails the build if the server can't be reached or doesn't expose the tool:

```bash
set -euo pipefail

mcp-inspector --cli --config ./ci-servers.json --server my-server \
  --stored-auth-only --method tools/list --format json \
 | jq -e '.result.tools | map(.name) | index("get_weather")' > /dev/null
```

**Comment 3: gate on schema portability.** Plain `tools/list` prints only a one-line count of tool-schema portability problems. Adding `--strict` writes each problem to stderr with its path, issue and suggested fix, and exits `6` if any has error severity. Under `--format json`, the findings are folded into the output as `schemaFindings`.

```bash
mcp-inspector --cli --config ./ci-servers.json --server my-server \
  --stored-auth-only --method tools/list --strict > /dev/null
```